**`worker(...).run()` for self-hosted environments (Anthropic Python SDK)**

Calling `.run()` on the beta, async-only worker starts serving a managed agent's self-hosted environment and loops until the task is cancelled. Its `tools` argument takes either a list or a function of each session's `AgentToolContext`, the object for the workdir and skills. When omitted, it defaults to `beta_agent_toolset_20260401(env)`.

```python
import os
from anthropic import AsyncAnthropic
from anthropic.lib.tools import beta_async_tool
from anthropic.lib.tools.agent_toolset import beta_agent_toolset_20260401

client = AsyncAnthropic()


@beta_async_tool
async def deploy(target: str) -> str:
    ...


await client.beta.environments.work.worker(
    environment_id=os.environ["ANTHROPIC_ENVIRONMENT_ID"],
    environment_key=os.environ["ANTHROPIC_ENVIRONMENT_KEY"],
    workdir="/workspace",
    tools=lambda env: [*beta_agent_toolset_20260401(env), deploy],
).run()
```

Run it in a container or similar boundary, since `bash` is unrestricted.